A runbook for a SQL-generation tool needs a line telling the admin where to accept Anthropic's agreement for offering clients no data retention. The company calls the Claude API directly today, and a sister product runs on Amazon Bedrock.

The two products need different lines. For an organization on the Claude API, the admin signs in to the Verification Portal at https://portal.anthropic.com/programs/platform-terms and selects the organization. The **Platform Zero Data Retention terms** are under **Programs**, and the person accepting is an admin of the organization that creates the user profiles. A platform that uses Amazon Bedrock starts in AWS instead of at that address. The runbook should also warn about timing: accepting too early can give zero data retention (ZDR) to end customers who aren't eligible, so the admin reads about separating eligible traffic beforehand.